The developer of a spreadsheet-analysis assistant worries about a silent failure: if the token for an unfinished turn is bad, will Claude begin the whole analysis again without saying so? He has started writing code that compares outputs to detect a restart.

That code isn't needed. With Resumable Messages, the Claude Platform beta enabled by the header `resumption-2026-10-08`, the API returns an error when it can't resume a turn, and it doesn't start the turn over. The 400 responses have the type `invalid_request_error` and carry a code in `error.details.error_code`. The codes are:

- `resumption_request_changed`
- `resumption_token_invalid`
- `resumption_token_unusable`
- `resumption_token_required`

Each code has its own fix, so the assistant can read `error.details.error_code` and branch on it. For example, `resumption_request_changed` calls for correcting the request and sending the same token.